A brand manager wants anyone in the company to be able to rough out slides, campaign material or interface pieces without drifting from the house style. She also wants stricter treatment for anything that reaches the product. Heidi works with both aims, as Dr. Thomas Kelly, its co-founder and CEO, described in "The Claude Code guide for startups" (August 20, 2026).

"Anyone on the team can draft product components, marketing collateral or deck material from Claude Code using our design system as reference," he said. The design system gives every drafter the same reference point. Kelly attached a condition: AI that touches the product must clear a much higher bar. He said Claude Code helps Heidi meet that bar with more precision. The brand manager could likewise give Claude Code her design system as a reference while holding product-facing work to the higher standard.